**Design note: scope and credentials for a Claude Enterprise warehouse loader**

*Goal.* A nightly job copies Claude Enterprise data into the company warehouse so that analysts can study adoption next to spend.

*Adoption feed.* The loader reads from the Claude Enterprise Analytics API, whose endpoints return engagement, adoption and cost data across Claude products such as chat, projects and Claude Code. The coverage includes user activity, active-user summaries, and project, skill and connector usage. Implementers should take paths and parameters from the endpoint reference at https://platform.claude.com/docs/en/api/beta/organization/analytics. The default rate limit is 60 requests per minute across all endpoints in this API, counted for the organization and not for each key, so adding keys would not speed up the job. If the company runs Claude Code through Amazon Bedrock, this API returns no Claude Code activity for that usage.

*Token and spend feed.* Analysts also asked for token counts and costs as a table in their own right. That is the purpose of the Usage and Cost Analytics API, which tracks an organization's token usage and costs and suits requests for spend data as opposed to product analytics. It serves Claude Enterprise organizations as well as Claude Console ones.

*Credentials.* One secret covers both feeds. An Analytics API key is an Enterprise Admin API key carrying the `read:analytics` scope, and it works with the Claude Enterprise Analytics API and the Usage and Cost Analytics API. The primary owner creates it on the API settings page in claude.ai (**API** under **Organization settings**). A Console Admin API key is ruled out, since it cannot call the Claude Enterprise Analytics API.

*Out of scope.* The loader does not collect audit or compliance data. Those records belong to the Compliance API, which has its own key types and would be provisioned separately from this design.